Every follow-up request in a compacted Claude API conversation has to carry something besides the visible replies. The beta feature that summarizes earlier context, available on Fable / Mythos 5/5.1/5.2, Opus 4.6+ and Sonnet 4.6+, puts an extra block in its response, and the client is responsible for returning it. A TypeScript loop does so by pushing the response's complete content into the history. The item being preserved is the `compaction` block.

```typescript
const response = await client.beta.messages.create({
  betas: ["compact-2026-01-12"],
  model: "claude-opus-5-6",
  max_tokens: 16000,
  messages,
  context_management: { edits: [{ type: "compact_20260112" }] },
});

// Full content, not just the text
messages.push({ role: "assistant", content: response.content });
```